The `docket-watcher` README, which documents a docket-monitoring Claude Managed Agent template in Anthropic's anthropics/claude-for-legal repository, explains why its computed deadlines can be wrong. It says court deadline rules vary by jurisdiction, court, judge and local rule, and that a standing order or a case-specific case management order can modify them. It adds that judges override defaults by individual order, that local rules change, and that the date the clerk actually docketed service may differ from the date the docket displays.